Two friends want to build a consumer health app but can't afford to hire engineers. They wonder whether a pair of founders can really ship such a product and keep it running for a large audience.

Juno offers one example. It is an AI health assistant for people with chronic illness, and it took shape during Y Combinator's Spring 2026 batch, when its two-person team had to ship fast. According to the Claude customer case study on Juno, the company onboarded more than 100,000 patients after launching in October. The case study says the app was built and maintained by that two-person team using Claude Code, Anthropic's agentic coding tool. Co-founder and CEO Marshall Gould described the constraint this way: "Being a team of two, you have to be extremely efficient."